`{"type": "mcp_toolset", "mcp_server_name": "<server-name>"}` is a mandatory item in `tools` whenever a Claude Messages API request uses the MCP connector (beta `mcp-client-2025-11-20`), which calls tools on a remote MCP server. Defining the server in `mcp_servers` does not suffice by itself, since the two parameters are required together. A request that lists a server but omits this entry is rejected with a validation error.

```python
mcp_servers=[{"type": "url", "url": "https://example/sse", "name": "example-mcp"}],
tools=[{"type": "mcp_toolset", "mcp_server_name": "example-mcp"}],
```